A mailroom-automation product uses Claude to sort scanned letters for its business customers. One customer, a dental group, forwards patient correspondence that contains protected health information (PHI). The developer reasons that the data belongs to the customer and that the company has a Business Associate Agreement (BAA) with Anthropic, so the usual workspace should do.

If that workspace uses Enterprise Frontier Safeguards (EFS), the letters must not go there. On Claude Platform, EFS is not a HIPAA-eligible service and is not covered under the company's BAA. The rule against sending PHI to an EFS workspace includes PHI sent on behalf of customers, so ownership of the data changes nothing.

The developer keeps the dental group's letters out of every EFS workspace. A company whose customer traffic includes PHI plans to split that traffic before it accepts the EFS terms.